Leila builds a travel-planning agent in which a single request can run through several rounds of server-side tool use. She wants to see how tokens pile up from round to round and how large the context ended up.

The per-iteration usage in the Claude beta Messages API, `BetaIterationsUsage` under `usage.iterations`, answers both questions through its `message` entries. These represent model sampling iterations, such as the turns of a server-side tool use loop. Read in sequence, they let Leila understand token accumulation across the loop, and the last `message` entry is the one from which she calculates the context window size.

She filters by `type`, because the array can hold other kinds of entries:

```python
messages = [e for e in usage["iterations"] if e["type"] == "message"]
for e in messages:
    print(e["input_tokens"], e["output_tokens"])
if messages:
    last_message = messages[-1]
```